Nadia, a freelance web developer, wants Claude Code to run her build scripts and fetch packages. Before she lets it, she wants to know whether anything looks at a command before it executes.

Auto mode, one of Claude Code's permission modes, provides that check. In auto mode, a classifier checks actions such as shell commands and network requests before they run.

Where the checking happens depends on her setup. Wherever server-side checks are on, the server performs most of those checks as part of the session's own model requests. If the server's checks don't reach her session, Claude Code makes its own classifier requests instead and shows a notice saying the session isn't eligible. Those separate requests count toward her token usage, unless the API has stopped accepting them.